A tooling designer has installed the plugin and asked it to work with her models, but it will not connect to her CAD program, even though the address is supposed to be preset.

Autodesk Fusion is the one connector declared in the `.mcp.json` of Anthropic's Claude for Manufacturing plugin. Its address is already set, but it needs one action from the user before it will connect. In the Fusion desktop app she opens Preferences → General → API and enables **Fusion MCP Server**.

Two conditions remain. The server runs locally on her machine, and it needs Fusion open with a document. Also, if she changed the port from 27182, she must set `FUSION_MCP_PORT`. The connection matters for `design-space-explore`, the skill that generates CAD variants and needs a live CAD connection to run.